**The division of labor in the Claude Fable 5.1 long-output note**

Anthropic's long-output note, added to the user message at `xhigh` or `max` effort, assigns Claude Fable 5.1's reasoning and output separate jobs on deliverables such as a multi-section document, a large table or dataset, or a complete code file. Reasoning is for understanding the request, checking the inputs, and settling structure and difficult decisions. Output is for writing. The note also warns against duplication:

```text
Composing an entire output or deliverable in full as reasoning and then again as a reply would double the length of the turn without improving the result, so don't do that.
```